`io.swagger.v3.oas.annotations.media` is the package of Swagger Core (OpenAPI 3) annotations that the Claude Java SDK reads for type-specific constraints on structured outputs classes. `@Schema` can set a format on a `String`, and `@ArraySchema` can set a minimum length on a list. If a Jackson annotation and a Swagger annotation set the same schema field, the Jackson value is used.

```java
import io.swagger.v3.oas.annotations.media.ArraySchema;
import io.swagger.v3.oas.annotations.media.Schema;

static class Concert {
    @Schema(format = "date")
    public String performedOn;

    @ArraySchema(minItems = 1)
    public List<String> performers;
}
```